After a Claude API call fails because another Claude organization owns its key, swapping in a credential from the organization that runs the session may look like the quickest repair. For Claude Managed Agents (beta) cloud sandboxes with `limited` networking, that substitution should not be made, whether the replacement is an API key or an access token. The correct response to the limited-sandbox restrictions is relocating the call outside the sandbox.